**Asking for specific event types from any client**

A session in Claude Managed Agents, a beta feature, records many kinds of events, and a request for past events can name just the kinds it needs, for example `agent.tool_use`. Without a filter, the request retrieves the full history. How the filter is written depends on the client:

| Client | Filter |
|---|---|
| Python SDK | `types` |
| curl | `types[]` |
| CLI | `--type` |
| C# and Go SDKs | `Types` |